Claude Code and Claude Cowork became available in Claude for Government Desktop as a public beta, Anthropic announced on July 7, 2026. The release is for public sector teams, and the surface that it covers is Desktop. Anthropic's changelog entry carried a Beta label and the title "Claude Code and Cowork are now available in Claude for Government".